When a couple drops a cousin from the guest list, a wedding seating planner on Claude Fable 5.2 goes back and overwrites the message where the list was first pasted. The developer wants to know what this costs.

Claude Fable 5.2 has preserved thinking: each `thinking` block is tied by its `signature` to the conversation that came before it, and the Claude API checks that tie when the transcript is sent again. Rewriting an earlier turn between requests has one of two outcomes. Under `drop_block`, the reasoning after the edit point is lost. Under `error`, the request fails.

The planner can avoid both by leaving the original message alone and adding the updated list as a new turn. An application that changes nothing it has already sent, directly or indirectly, never notices the check.